The value `2026-10-21` appears in each of Anthropic's example requests for the Claude API's Get Workspace endpoint, as in this call:

```bash
curl https://api.anthropic.com/v1/organizations/workspaces/$WORKSPACE_ID \
    -H 'anthropic-version: 2026-10-21' \
    -H "Authorization: Bearer $ANTHROPIC_API_KEY"
```

That date-shaped string is sent as a request header, and Get Workspace marks the header as optional rather than required. The header that carries it is named `anthropic-version`, and its type is string.